Two complaints land on the same morning for the developer of a syndicated loan desk's internal tool. One analyst cannot locate the credit agreement that answers her question among thousands on file. Another found his agreement easily, but says Claude's summary used the wrong legal terms.

These call for different advanced techniques. The first complaint is about exploring a large collection, which is the job of summary indexed documents. In that retrieval-augmented generation (RAG) approach, Claude summarizes each document concisely and then ranks the summaries by relevance to the query.

The second complaint concerns the quality of the summary itself. Fine-tuning addresses that: Claude is retrained on original documents paired with corrected summaries, so it adapts to the desk's specific use case. It is currently available only through Amazon Bedrock.

The developer files the first ticket under retrieval and the second under summary generation.